# Administering Claude Code: four controls from version 2.1.83

Claude Code 2.1.83, released on March 25, 2026, included four changes for people who configure Claude Code for others. The steps below pair each administrative task with the change that addressed it.

**1. Split policy between teams.** Organization policy had one file, `managed-settings.json`. Version 2.1.83 added a drop-in directory next to it, `managed-settings.d/`, where separate teams could each deploy an independent policy fragment. Claude Code merged the fragments alphabetically.

**2. Decide what a sandbox failure should do.** An enabled sandbox might be unable to start, and Claude Code could then run unsandboxed. The new `sandbox.failIfUnavailable` setting changed that outcome: Claude Code exited with an error when the sandbox was enabled but could not start.

**3. Choose whether deep links are registered.** Deep links are URLs that use the `claude-cli://` scheme, and they depend on a registered protocol handler. The `disableDeepLinkRegistration` setting, also new in 2.1.83, prevented that registration. On Linux machines where registration went ahead, the same version made it respect the `XDG_DATA_HOME` environment variable.

**4. Expect one connection where a plugin overlaps a connector.** A plugin can bring its own MCP (Model Context Protocol) server, and that server may duplicate a connector that the organization manages. From 2.1.83, Claude Code suppressed the plugin's duplicate server and did not run a second connection.

Before relying on any of these, confirm the installed version on the target machine:

```bash
claude --version
```

All four changes first shipped in 2.1.83.